`allowedEgressHosts`, the Claude Desktop managed configuration key that lists allowed hosts and that was formerly named `coworkEgressAllowedHosts`, changed how additions take effect in v20.3155.1, dated 2026-12-24. From that version, a host that an administrator added to the list worked without an app restart. The change as announced concerned hosts being added.